An event planner's developer built a coordinator that delegates venue research to a helper agent. The helper's reports come back as loose paragraphs, arranged differently each time, and he wants named fields that the coordinator can pass on to the next agent.

The Claude Cookbook's multiagent notebook for Claude Managed Agents (published July 15, 2026; beta header `managed-agents-2026-04-01`) shows a pattern he can borrow. Each subagent's system prompt tells it to return results to the coordinator via `send_to_parent` and spells out the JSON shape. The notebook's standards researcher ends its Python prompt string this way:

```python
"""Return via send_to_parent:
{"standards": [...], "prior_knowledge": ..., "leads_to": ...,
"misconceptions": [...], "sources": [...]}"""
```

Its lesson writer does the same with a `days` list. For venue research, he would keep the `send_to_parent` instruction in the helper's system prompt and swap in his own field names.